`client.messages().create_stream(params)` returns Claude API events as they arrive, in the Anthropic Rust SDK (beta). A `while let` loop reads them with `stream.try_next().await?`, and `event.text_delta()` returns an `Option` holding the event's text. The `accumulate()` call shown here additionally builds the full message.

```rust
let mut stream = client.messages().create_stream(params).accumulate().await?;
while let Some(event) = stream.try_next().await? {
    if let Some(text) = event.text_delta() {
        print!("{text}");
    }
}
```